The effort control in claude.ai and Cowork is a setting that lets users choose how much effort Claude puts into a response. Anthropic introduced it as new in the changelog entry for Claude Opus 4.8. It sits next to the model selector, the menu for picking a model, and it is available on all plans.